**Q: What does `inference_geo` do in Claude Managed Agents, and am I stuck with one value for every session?**

It pins where model inference runs, which makes it the data residency setting. You set it as `model.inference_geo` on the agent, the persisted config that holds the model, system prompt and tools.

You aren't stuck with that value, because an individual session can override it. That's an override of the agent's configuration for one session; `model` isn't a top-level field of `sessions.create()`.

One constraint matters if you coordinate several agents: the setting is subject to roster uniformity, so account for that when you configure a multiagent roster. Managed Agents is a beta feature.